**Why would a reviewer reject `--reuse-values` in our MCP tunnel upgrade script? It has never thrown an error.**

The failure it risks produces no error. When you run `helm upgrade` on Anthropic's MCP tunnel chart (research preview on Claude Platform) with `--reuse-values`, Helm's deep-merge behavior can silently fail to remove routes that you deleted. A route you dropped from `gateway.config.routes` can therefore survive the upgrade.

Maintain one complete `values.yaml` that describes the whole configuration, and hand it to Helm with `-f`:

```bash
helm upgrade mcp-tunnel \
  oci://us-docker.pkg.dev/anthropic-public-registry/charts/mcp-tunnel \
  --version 2.1.0 \
  -n mcp-tunnel \
  -f values.yaml
```